How does a reviewer see that Anthropic has processed the team's findings on an investigation request? In Enterprise Frontier Safeguards (beta), the place to look is the request itself, the JSON file that Anthropic put in the Case bucket. Once Anthropic has read a valid response, it writes that file again with a changed status. The rewritten Safety Case file carries `closed` in `status.type`, and the reviewer should then move on to `status.reason` in it.